Two Amazon S3 buckets were prepared for a hotel group's guest-messaging assistant, a main one and a spare, and both passed their setup tests. Months later a developer needs to know which one the assistant's workspace points at.

The status of each bucket in Enterprise Frontier Safeguards (EFS, in beta) customer-owned storage separates them. **Active** in the Claude Console means that one or more workspaces are set to use the bucket; the Admin API reports this as a `status.type` of `active`. **Ready**, which the API calls `available`, describes a bucket that has been activated but that no workspace uses.

If the spare was never assigned, it reads **Ready** and the main bucket reads **Active**. Code that looks for in-use buckets should match `active`, since `available` says only that activation is done.